**Do MCP tool calls share the 20-minute model timeout on self-hosted Claude Managed Agents?**

They don't. MCP tool calls have their own limit, `limits.mcp_call_timeout`, which defaults to `4m`. It sets how long one MCP tool call can run before the server gives it up. The `20m` default belongs to `limits.model_call_timeout`, which covers model calls.

The environment variable for the MCP limit is `CMA_LIMITS__MCP_CALL_TIMEOUT`. To change the value, edit the server's YAML settings file: `compose.config.yaml` on Docker Compose, or the `server.config` value of the server Helm chart on Kubernetes. Then restart your servers and check that they started.